**Decision record: permissions for our unattended eval rounds**

*Context.* We want `/claude-api hillclimb` to run several rounds on our Claude-powered app without a person at the keyboard. Each round launches the eval runner through a `Bash` call, and we had to decide how that call gets permission.

*Option 1: allow nothing in advance.* Rejected. A permission prompt raised during an unattended round has nobody to answer it, so the round would stall.

*Option 2: allow a broad set of commands and rely on the harness-integrity gate.* Rejected. The gate is the hash check in the eval scaffold's runner that notices edits to harness files. It detects changes and is not a second security boundary. An agent able to write anywhere we can write is beyond what the gate can stop. The security boundary for the loop is the session allowlist entry, and widening the entry widens the boundary.

*Option 3: allow the exact runner command for the session, and only that command.* Accepted. The agent shows us the command before the first unattended round, and we approve it then.

*Consequences.* Our approval is standing approval for the session. Everything that the allowed command executes runs under it. For that reason the runner's dependencies stay pinned. We keep a lockfile and install from it with:

```
npm ci
```

*Review rule.* Any request to add a second command to the entry is treated as a change to the loop's security boundary and needs a person's decision.